After nine years at a large firm, a trial lawyer is opening her own one-person office. Her brother-in-law runs disputes inside a retail company's legal department and has recommended a Claude plugin that he uses. She doubts that something suited to a company lawyer would fit a practice in which she is the only attorney.

The plugin is Litigation Legal, from the Claude marketplace, and its listing answers her doubt in one line: "Adapts to how you work litigation: in-house, firm, or solo." All three settings are named, so his in-house role, her old firm job and her new solo practice are each covered. The plugin includes cold-start-interview, which branches by role (in-house, firm associate, solo), and customize, which lets her adjust the practice role later without re-running the whole interview.